The Activity Feed, audit logs, and telemetry network traffic such as OpenTelemetry are kept under Anthropic's key on Claude Platform, including for organizations that use customer-managed encryption keys (CMEK). The exclusion has a purpose. It allows the organization to maintain compliance even in a situation where its own key can't be used.